"Where do I send the access key?" asks a developer at an aquarium-supply shop, who is used to handing vendors a credential. He wants Anthropic to write his Claude shopping assistant's safety data into a bucket in his own AWS account.

Customer-owned storage, part of Enterprise Frontier Safeguards (EFS, in beta), works through roles. He creates IAM roles in his account, either with the CloudFormation or Terraform setup file or with his own tooling. Anthropic assumes those roles from its AWS account `804820989669`, and whatever it does in Amazon S3 and AWS KMS, it does as those roles.

He also has nothing to add for Anthropic in the policy of the bucket's KMS key. As the setup file creates it, that key policy names neither Anthropic nor the roles, and the shop's own account administers the key.